**Q: What can the CockroachDB plugin for Claude Code do to help me see what's going on inside a running cluster?**

Look at its observability and diagnostics skills, one of the 9 operational domains in the CockroachDB plugin's set of 22+ structured skills. According to the plugin's marketplace listing, this domain covers three topics:

- range distribution analysis
- statement and transaction fingerprint profiling
- live SQL activity triage

The plugin also has a specialized DBA agent, which the listing recommends for autonomous deep-dive diagnostics. A prompt it suggests for that agent is "Check my cluster health and recommend improvements".